To make sure an unconfirmed rule gets checked before anyone treats it as a compliance gap again, Anthropic's claude-for-legal regulatory-legal plugin keeps such items out of its overdue and due-soon lists and places them under `watch`, whose revisit schedule requires a check of the rule's status. Claude is instructed to label the item "Review needed", state how many days late it would be if the rule is in force as published, and advise verifying status before escalation. These directions come from the gap-surfacer skill.